The `withRawResponse()` prefix can go in front of any HTTP method call in the Anthropic Java SDK, and it gives access to HTTP headers, status codes and the raw response body. On a Messages call to the Claude API, the result is an `HttpResponseFor<Message>`, whose `statusCode()` returns an `int` and whose `headers()` returns a `Headers` object. Both types are in `com.anthropic.core.http`. Here `client` is an `AnthropicClient` and `params` is a `MessageCreateParams`:

```java
import com.anthropic.core.http.Headers;
import com.anthropic.core.http.HttpResponseFor;

HttpResponseFor<Message> message = client.messages().withRawResponse().create(params);

int statusCode = message.statusCode();

Headers headers = message.headers();
```